**Where a tool's name, description and arguments come from**

Three pieces describe a tool on a Model Context Protocol (MCP) server: a name, a description and a set of arguments. With version 1 of the MCP Python SDK, they come from two places in the code. The required arguments are taken from the parameters of the Python function. The name and description are passed to the decorator above it, `@mcp.tool`, where `mcp` is the `FastMCP` server object.

```python
@mcp.tool(
    name="edit_document",
    description="Edit a document by replacing a string in the documents content with a new string."
)
def edit_document(
    doc_id: str = Field(description="Id of the document that will be edited"),
    old_str: str = Field(description="The text to replace. Must match exactly, including whitespace."),
    new_str: str = Field(description="The new text to insert in place of the old text.")
):
    docs[doc_id] = docs[doc_id].replace(old_str, new_str)
```

`Field` comes from Pydantic, and `docs` is a dictionary of documents.